For a ski-resort concierge bot, a developer wants a post-deploy script that builds the address Claude uses to reach the lift-status MCP server. So far he has pasted the hostname in by hand. The cluster runs the Helm chart for MCP tunnels on Claude Platform (research preview), installed with programmatic access.

After such an install, the tunnel domain is stored in the `mcp-tunnel` Secret, and the script can decode it:

```bash
kubectl -n mcp-tunnel get secret mcp-tunnel \
  -o jsonpath='{.data.tunnel-domain}' | base64 -d
```

The result completes the URL `https://<route>.<your-tunnel-domain>/<path>`, where `<route>` is a key from `gateway.config.routes`.

A colleague without `kubectl` can use the Claude Console. She opens the MCP tunnels page at `platform.claude.com/workspaces/default/resources/mcp-tunnels`, chooses the workspace holding the tunnel in the sidebar's workspace picker, and opens the tunnel's detail page, which shows the domain.